Before promising anyone their money back, Amara, who sells handmade ceramics, always wants two answers: did this person really pay, and have they bought from her before? The ticket-deflector skill in Anthropic's Small Business plugin has a refund-request example in which Claude gathers this context before drafting a reply. The PayPal lookup finds the transaction matching the customer's email address and returns its ID, amount, date, status and whether a refund has already been issued. In the sample data that is PP-3847-XXXX, USD 64.00, 2026-03-28, Completed, with no refund issued. The HubSpot lookup then returns the contact's lifecycle stage, number of prior orders and notes; the sample shows the stage Customer, 2 prior orders and the note "Returning customer — sent holiday promo Dec 2025." Amara's two questions are both answered before the draft is written.